An agent drafting a long report may need a routine lookup done along the way, and a cheaper model could handle it. Changing the session's model for that step would invalidate the Claude API prompt cache. The cache-preserving approach keeps one model for the main loop and delegates the lookup to a subagent running the cheaper model. Developers on Managed Agents set this up as an entry in the `multiagent` roster.